`database.url` is the fallback location for the connection string when you test a self-hosted Claude Managed Agents backup on Kubernetes. Look in the server values file at `migrate.database.url` first, and use `database.url` only if that value isn't set. The string names the database and the role that the test commands use. Remove any password from it, because the load command prompts for one, and change any certificate path to point at a copy on the machine you're working from.